**Resending identical agent settings doesn't add a version**

A CI job that syncs checked-in agent definitions may submit values that already match what's stored. In the Claude Managed Agents beta, such a request leaves the agent's version history as it was, and the response carries the version that already existed. A higher `version` appears only after a real configuration change, for example a different `system` prompt. This comparison against the current version is called no-op detection.